**`session_state_changed` and MCP elicitations**

`session_state_changed` events in the Claude Agent SDK for TypeScript are enabled with an environment variable:

```sh
CLAUDE_CODE_EMIT_SESSION_STATE_EVENTS=1
```

Version 0.3.280 changed them to report `requires_action` while an MCP elicitation (an MCP server's request for user input) waits on the user, the same as for permission prompts. That version also changed headless sessions to cancel an MCP server's pending form question when the tool call that drew it ends.